**Q: We've used elicitation for simple prompts in our MCP server. Now users must choose from a few hundred items, with thumbnails. I think that's past what elicitation handles. Correct?**

Correct on both counts. Elicitation, MCP's native mid-tool-call form, covers confirm dialogs, enum pickers and short flat forms. The elicitation reference of the `build-mcp-server` skill in Anthropic's `mcp-server-dev` plugin says to escalate to `build-mcp-app` widgets, interactive UI rendered inline in chat, when data doesn't fit elicitation's schema constraints or rich UI is needed. Its cases are nested or complex data structures, scrollable or searchable lists (100+ items), visual preview before choosing (image thumbnails, file tree), live-updating progress or streaming content, and custom layouts, charts or maps.